ZDR eligibility, meaning which end customers qualify for zero data retention, is handled along one of two paths for organizations with Claude API user profiles. On one path, the organization checks which end customers are eligible. On the other, end customers apply to Anthropic for ZDR and the organization doesn't check them itself. The second path applies only if Anthropic told the organization that its end customers, the customers using Claude through its product or platform, apply that way.